`client.beta.files` is the Anthropic SDK namespace used to list the files of a Claude Managed Agents (beta) session, and it does not add `managed-agents-2026-04-01` to its requests. Filtering by `scope_id` requires that header, so the first call below is missing it and the second is complete (TypeScript-style syntax):

```typescript
// lacks the required beta header
client.beta.files.list({scope_id: session.id})

// header passed explicitly
client.beta.files.list({scope_id: session.id, betas: ["managed-agents-2026-04-01"]})
```

The word `beta` in the namespace path does not mean that the Managed Agents header gets attached.